# How to Install Anthropic's Sales Plugin and Run the First Skills

These steps apply to the Sales plugin from the GitHub repository anthropics/knowledge-work-plugins, which is built primarily for Cowork and also works in Claude Code.

**1. Install it.** Add the repository as a plugin marketplace, then install the plugin from it:

```bash
claude plugin marketplace add anthropics/knowledge-work-plugins
claude plugin install sales@knowledge-work-plugins
```

**2. Learn the two ways to start a skill.** A skill is a unit of the plugin that handles one sales task. It runs when your request matches it, or you can call it by name with the `/sales:` prefix:

```
/sales:call-summary
```

**3. Run `setup`.** This first-run skill shows what is connected and what each tool unlocks. It also learns how you write and renders a starter dashboard.

**4. Decide what the skills will read.** The plugin works with your team's CRM (customer relationship management system), email, calendar, chat and call recorder. If none of them is connected, upload a pipeline export, a transcript or a list of accounts, and the skill uses that file.

**5. Try the daily skills.** `daily-briefing` gives a morning rundown of today's meetings with account context, deals closing soon, customer emails waiting and top actions. Before a meeting, `call-prep` produces a brief covering attendees, account history, prior call context, open opportunity status and discovery questions. Afterwards, `call-summary` turns a transcript or call notes into a follow-up email draft, a team summary and proposed CRM updates.